**The `tools` argument of `anthropic_beta_agent`**

`tools` is an optional list on the `anthropic_beta_agent` resource of the Anthropic Terraform provider. Each entry is a tool configuration made available to the Claude Managed Agents agent. The limit is 256 tools, counted across all toolsets in the list together. The provider's documented example uses one entry:

```terraform
tools = [{ agent_toolset_20260401 = {} }]
```